Developers who use prompt caching with Resumable Messages (beta) on Claude Models on Google Cloud (Google managed) are generally told to place `messages` before `resumption` and other changing top-level fields. Four SDKs take a different route: Python, Go, Java, and PHP. With these, skip the field ordering and repeat one value from the first request of the turn through each resuming request. The field to hold fixed is `max_tokens`, which PHP spells `maxTokens`, Java sets with `.maxTokens()`, and Go names `MaxTokens`.